**The `user_profile_id` variable in the EFS Terraform defaults to empty, so it's optional and harmless to skip, isn't it?**

Only when the bucket isn't for one customer of a company that offers Claude to its own customers. For such a customer's Enterprise Frontier Safeguards (EFS) bucket, pass that customer's ID, which starts with `uprof_`, on every apply, unless it's already written into your copy of the file:

```bash
-var "user_profile_id=<customer's user profile ID>"
```

The value narrows the IAM roles: they accept only the calls Anthropic makes for that customer. Left empty, they accept calls for the whole organization that `organization_id` names, which can include the company's other customers. The company has the ID, so ask it. If you are that company and apply the file for a customer, pass the ID the same way.